**Q: Which beta header and token threshold do I set so the Claude API memory tool starts saving notes?**

Neither applies. As of March 2026, the memory tool, identifier `memory_20250818`, is standalone and needs no beta header. It also has no token threshold: the model triggers it itself, as a tool call, to write or read notes kept outside the context window. You may be thinking of the other two context features. Compaction (`compact_20260112`) and tool-result clearing (`clear_tool_uses_20250919`) each require a beta header and run server-side once a token threshold is crossed. For memory, your job is to implement the storage that handles the model's calls.